**Refreshing won't move it along**

While testing an agent that reorganizes photo folders for a sports-photography agency, Keiko keeps reloading the browser tab. Progress has stopped, the label on the session reads **Idle**, and she suspects a stale page.

In the console of a self-hosted Claude Managed Agents server, the session's page updates as the agent works. The **Idle** badge can mean that the next move is hers: the badge says **Idle** while a tool call waits for the user. The place to look is the card for that tool call. A call that is waiting for her shows two choices, **Approve** and **Deny**. Keiko finds the card, reads what the agent wants to do to the folders, and clicks one of them.